Elena, a backend developer with no admin role, has two wishes. She wants Claude to point out database queries that lack a timeout, and she wants her team's second repository to get automated feedback too.

Claude Code Review splits these between developers and admins. Elena can handle the first herself from GitHub: committing `REVIEW.md` and `CLAUDE.md` files to the repository changes what reviews flag, for example by adding a check like the one she has in mind.

The second wish needs someone else. Developers ask an Owner or Claude Ship admin of the Claude organization to change which repositories get reviews, the review level (how thorough each review is), or the **Review runs** setting (when pull requests get reviewed). Elena therefore commits her check and sends her admin a request to add the other repository.